**Why is Claude ignoring my imported project's instructions?**

*I copied a project from Claude for Government Web into Claude Desktop. On the web it had instructions about formatting our weekly reports, and now Claude doesn't apply them. Did something break?*

This is expected after an import. A project that had instructions shows a notice in Claude Desktop, and Claude won't follow those instructions until you accept them. You have two ways to do that. Select **Review instructions** if you want to edit them and save the result, or select **Use as is** to accept them unchanged. Open your weekly reports project, find the notice, and pick whichever fits.